# Troubleshooting Guide: Unfamiliar Behavior After Updating to Claude Code 2.1.251

**Observation: an approval request appears for custom headers.**
Check where `ANTHROPIC_CUSTOM_HEADERS` is defined and what it contains. In Claude Code 2.1.251, a value supplied by managed or project settings needs approval if it sets a header for credentials, org/tenant, routing, or API behavior. Two examples of affected headers are `Authorization` and `Host`.

**Observation: `/schedule` will not attach an MCP server to a routine.**
MCP servers configured in Claude Code can't be attached to cloud routines. Earlier versions showed only a bare "No MCP connectors" message in this situation. The release improved `/schedule` so that it explains the limitation.

**Observation: an install suggestion appears only after the prompt is sent.**
The delay is intended. Plugin/LSP install suggestions hold back until you have sent or cleared your draft, and the auto-mode default offer does the same. The reason is to keep the Enter that sends your prompt from answering them.

**Observation: a tool call came out malformed and was retried.**
When the model's tool call is malformed, Claude Code 2.1.251 leaves the broken output out of the context used for the retry. The improvement extends to Bedrock, Vertex, and Foundry.

**Observation: a cloud session's Bash command lost its connection.**
Read the tool result. If the session's network proxy dropped the connection during the command, the result in this version names the host and the reason, where it once said only "connection reset".